A meeting-notes app has just switched its AWS account's Amazon Bedrock retention mode to `none`, which blocks models that would store requests or responses. The team is setting up zero data retention (ZDR) for eligible end customers. One question is open: the earlier `allowed_modes` check on `bedrock-mantle` never found one of their Claude models, which Bedrock might offer only on `bedrock-runtime`.

A test request settles it. The developer sends one to every model that the check didn't find and reads the outcome:

* **Amazon Bedrock answers:** the account can use that model with ZDR.
* **A `ValidationException` about the retention mode comes back:** he sets the earlier mode again and contacts his Anthropic account team.

The second case depends on having noted the old mode before the change. On `bedrock-runtime`, `aws bedrock get-account-data-retention --region us-east-1` shows the current mode.